A logistics company builds an internal adoption dashboard from the Claude Enterprise Analytics API. Its developer wants a tooltip explaining what turns an ordinary conversation into a "session" in Chat and Cowork unified.

The rule announced on November 20, 2026 ties a session to work that Claude does. A session starts the first time on a UTC day that Claude successfully runs a Bash command, creates a file, or edits a file in the chat. It ends when that UTC day ends.

The tooltip should also cover the previous rule. Under it, a chat counted as a session after it moved into a Cowork cloud session, a sandbox where Claude runs code, and it kept counting that way on later days. Uploading some types of files could cause that move.